In mid-July 2026, Sunita, who runs a small catering business, had a large backlog of paperwork and hesitated to delegate it for fear of running out of usage partway through. The timing was in her favor. To mark the July 7, 2026 launch of Claude Cowork on mobile and web, Anthropic extended doubled Cowork usage limits through August 5. Cowork is the product where a user hands Claude a task and Claude works across connected tools until it is done. Anthropic said the extension was there to leave plenty of room to try bigger tasks. For Sunita, that meant attempting her larger job on or before August 5, by pointing Claude at the folder and describing what done looked like.